**If I connect one GitHub repo to Claude Code on the web, what stops Claude from reaching repositories I haven't authorized?**

Git interactions in Claude Code on the web (now called cloud sessions) are handled through a secure proxy service. According to Anthropic, this proxy ensures that Claude can only access authorized repositories. Anthropic says the arrangement helps keep your code and credentials protected throughout the entire workflow. It works alongside the isolated sandbox, with network and filesystem restrictions, in which every task runs.